Which platforms let a Claude Managed Agents agent keep working during its tool calls, and what does a request need? There are three: Claude Platform on AWS, Claude Models on Google Cloud (Anthropic managed), and the Claude API. The capability, named async tools, is still in beta on all of them, so it is reached through a beta header. The required one is `managed-agents-2026-04-01`.